"Agents that remember", a Code with Claude 2026 workshop, begins with a Managed Agent that visibly forgets everything from one session to the next. Memory primitives are then layered in one at a time. A memory store comes first and provides persistence across sessions. The Dreaming Service follows, so that the agent improves from its own transcripts. The workshop's stated aim is that participants leave knowing which lever to reach for when their own agent forgets.